**Q: New to skills here. My Claude Code loop does the same mechanical steps every run. Should Claude just think through them each time?**

Put deterministic steps, the ones that go the same way every time, in a script. According to the Claude Code article "Loop engineering: Getting started with loops," executing a script costs less than having Claude reason its way through the same steps. The article illustrates this with a PDF skill: the skill can include a script for filling in forms, and Claude runs that script on each occasion rather than working out the code again from scratch. It appears among the article's tips for managing a loop's token usage.